An admin screen in a poetry-workshop platform lets staff tick the Claude models that should get a second try at a declined prompt. Someone unticked all of them while tidying up, and since then no declined prompt has been resent.

Those checkboxes feed the fallback list of client-side fallback, a Claude Platform beta in which SDK middleware retries refused requests on the models that a developer names. An empty list switches the middleware off. It stays installed on the client, but no refused request is retried.

Putting at least one supported model back, for example claude-sonnet-5-5, turns retries on again, and the developer can make the admin screen warn when the last box is cleared. The call must also use the beta Messages method, such as `client.beta.messages.create`, since the middleware leaves calls outside the beta namespace untouched.